# Code review: a refactoring agent on the TypeScript Agent SDK

The author wants an agent set up like Claude Code, with shell commands going through the team's MCP tool, `mcp__workspace__bash`. The submitted options for the Claude Agent SDK for TypeScript were:

```typescript
const options = {
  mcpServers: servers, // the team's MCP server configs
  toolAliases: { mcp__workspace__bash: "Bash" },
  taskBudget: 200000,
};
```

**1. The alias is reversed.** In `toolAliases`, the key is the built-in tool name and the value is the MCP tool name. Written correctly, it makes Claude call your MCP implementation instead of the built-in.

**2. `taskBudget` has the wrong shape.** It takes `{ total: number }`, counted in tokens. The budget is API-side: the model is told how many tokens remain so that it can pace tool use and wrap up before the limit. The option is alpha.

**3. There is no `systemPrompt`.** Omitting it yields a minimal prompt. Claude Code's system prompt comes from the `claude_code` preset, and `append` adds instructions to it. A plain string would give a custom prompt instead.

**4. State the tools.** `tools` accepts an array of names or the preset for Claude Code's default tools. Use `toolConfig` to configure how built-in tools behave.

**5. Other MCP servers aren't excluded.** `strictMcpConfig` defaults to `false`. Setting it to `true` uses the `mcpServers` entries and ignores project `.mcp.json`, user settings, servers from plugins, and claude.ai connectors.

Revised:

```typescript
const result = query({
  prompt: "Refactor the parser",
  options: {
    systemPrompt: { type: "preset", preset: "claude_code", append: "Keep diffs small." },
    tools: { type: "preset", preset: "claude_code" },
    mcpServers: servers,
    strictMcpConfig: true,
    toolAliases: { Bash: "mcp__workspace__bash" },
    taskBudget: { total: 200000 },
  },
});
```